Tomás runs a translation agency's internal tools, which already keep everything in an AWS bucket, and he wants his agent's conversations to land there too. With the Claude Agent SDK for TypeScript, the reference `S3SessionStore` adapter does this. It isn't on npm or maintained as production code, so he copies it from `examples/session-stores/s3` and installs `@aws-sdk/client-s3`. The constructor takes a `bucket`, a `prefix` and an `S3Client`, and the store then goes into the `sessionStore` option of `query()`:

```typescript
import { S3Client } from '@aws-sdk/client-s3'
import { query } from '@anthropic-ai/claude-agent-sdk'
import { S3SessionStore } from './S3SessionStore.js'

const store = new S3SessionStore({
  bucket: 'my-claude-sessions',
  prefix: 'transcripts',
  client: new S3Client({ region: 'us-east-1' }),
})

for await (const message of query({
  prompt: 'Hello!',
  options: { sessionStore: store },
})) {
  // ...
}
```

The IAM actions required on the bucket or prefix are `s3:PutObject`, `s3:GetObject`, `s3:ListBucket` and `s3:DeleteObject`.